Customers at a coffee-ordering kiosk drift away when the Claude-powered assistant pauses, and the vendor wonders whether paying extra for speed belongs in its tests.

Fast mode is a paid lever on Claude Platform, and it can join a latency sweep of model, effort and thinking as a fourth axis. It does so in three cases: the cost limit per task admits it; the vendor asks what it buys; or it is paired with savings, such as a smaller model, that could keep total cost per task within the limit.

Where the limit excludes it, nobody has asked, and no such pairing looks promising, fast mode is left untested. The table of options then lists it as "not tried: above your cost limit", with its price taken from the Fast Mode documentation.